"No new filings" describes only what a docket feed held when it was checked, and it does not establish that nothing happened in the case. Minute entries sometimes turn up days after the event they record, and clerks enter items late. For these reasons, teams are told before deployment not to read a quiet docket as a clean one. The warning appears in the README of `docket-watcher`, the docket-monitoring managed-agent template in Anthropic's anthropics/claude-for-legal repository.